Aisha logs plugin releases in a spreadsheet with a single "ID" column, and she can no longer tell which entries mean the plugin and which mean one release of it.

The response of Create Plugin Version (`POST /v1/organizations/plugins/{plugin_id}/versions`) in the Plugins API carries both identifiers, and their prefixes differ. A sample response includes:

```json
{
  "id": "pluginver_01KaZmQpRsTuVwXyZ2b4c6d8",
  "plugin_id": "plugin_01JyHfbRkZvD1gW7oTqXc3Ne"
}
```

Here `id` is the version's ID and starts with `pluginver_`, while `plugin_id` is the Plugin's ID and starts with `plugin_`. The URL path takes the `plugin_` value. Aisha can split her column in two and sort old entries by prefix.

The Plugins API is available only to Claude Enterprise organizations, not to Claude Platform (Claude Console) organizations or those with HIPAA readiness enabled.